`tools`, the array of tool definitions in a Claude API request, accepts two changes mid-conversation without harming earlier `thinking` blocks. The first is reordering, as long as each tool is otherwise unchanged: the preserved-thinking prefix check, which verifies the conversation before a replayed block, compares tools as a set keyed by name. The second is adding a tool marked `defer_loading: true`, on the condition that nothing has referenced that tool yet.